**Worked example: scoping a Computer Use test runner on Claude Platform**

A team wants Claude to operate a desktop application through long test sessions while engineers watch the progress live. The planning below turns that request into Claude API features and lists the work each one brings.

*Step 1: operating the desktop.* The team selects the Computer Use tool, which is set up with `computer_toolset_20260801`. That setup has four parts to learn: configs, member tools, batch actions, and the `toolset_name` that appears on results. An old prototype in the repository still uses `computer_20251124`, so the team schedules the migration steps that lead from that version to the toolset instead of copying the prototype unchanged.

*Step 2: handling more than one call.* The runner also has tools of its own for logging and for looking up test cases. With Parallel Tool Use, a single response can hold several tool calls. The team writes its loop to follow the result-formatting rules, since those rules keep parallel calls working. Disabling parallel calls is possible, and the team notes it as an alternative.

*Step 3: the live view.* Engineers want to see a tool's input while it is being written, which is what Fine-grained Tool Streaming provides. The cost is on the client side: the viewer may receive partial or invalid JSON and has to handle it.

*Step 4: long sessions.* The team considers Compaction, which has a configurable trigger and works with streaming. Compaction depends on supported models and on beta headers, so the plan includes confirming that the chosen model is supported and that the request sends the required header.